A program director at a literacy nonprofit holds several years of raw attendance and test-score records. Her funders want a clear account of what the numbers show. She is trying to judge whether one tool can support the work from the first look at the records to the final check.

The marketplace listing for Claude's Data plugin names four areas that it covers: SQL best practices across dialects, statistical analysis, data profiling and pre-delivery validation. Data profiling examines a dataset's shape and quality, and the `/explore-data` command does it. Pre-delivery validation checks an analysis before it is shared, through the `/validate` command. The listing describes the plugin as a way to "turn raw data into clear stories for stakeholders," and in her case the stakeholders are the funders.